# Web fetch and tracing in Claude Managed Agents sessions with async tools

Claude Managed Agents is in beta and uses the beta header `managed-agents-2026-04-01`. In a session with async tools, the agent's calls can be made by scripts, and a call can stay open for some time before it has a result. Both web fetch and OpenTelemetry spans work in such a session, and each comes with rules that a developer should know before relying on it.

## Web fetch

Whether a URL counts as one that appeared in the session matters to web fetch. With async tools, a URL that arrives inside a custom tool's result might not count. Suppose that a custom tool looks up a product and returns a link to its manual. The link is in the result, yet it might not qualify as having appeared in the session.

When the agent must fetch such a link, the developer takes two steps in order. The first is to confirm that the URL is one that the application expects. The second is to send that URL to the session in a `user.message` event.

## OpenTelemetry spans

A span is the unit that an OpenTelemetry trace records for a piece of work. A trace of a session with async tools doesn't contain a span for everything that happened. Two things are left out:

* **Scripts.** No script has a span of its own.
* **Calls without an event.** If a call has no event, it has no span either.

A developer who reads such a trace should therefore not conclude that a script never ran because no span represents it. The same caution applies to counting calls, since a count of spans leaves out every call that had no event.